On her first agent project, a junior developer at a travel company is tempted to design the most elaborate system she can, with agents running side by side and review loops on every output. She asks where a sensible person would begin.

Anthropic answers in its March 2026 article "Common workflow patterns for AI agents—and when to use them": start with the simplest pattern that solves the problem, and default to sequential, meaning tasks run in a fixed order.

The other two patterns come with conditions. She should move to a parallel workflow, where agents run at the same time, when latency is the bottleneck and the tasks are independent. She should add evaluator-optimizer loops, which refine an output through feedback, only when she can measure the quality improvement. Parallel work costs more in concurrent API calls, and the loops multiply token usage.